To rank HubSpot leads on a single scale, Anthropic's small-business plugin reduces each one to a number between 0 and 100. That number, called the composite, is defined as the sum of four dimensions worth 0–25 points apiece. The definition appears under the heading "Scoring model (0–100 composite)" in `hubspot-scoring.md`, the reference file of the plugin's lead-triage skill.